# Choosing where to change PR Steward's behavior

PR Steward is a Claude Code agent that pushes fixes to GitHub pull requests you open, in repositories where it's on. It begins with default instructions covering failing checks, review comments and the base branch. Those defaults are instructions to Claude, so they express what PR Steward aims to do. One matters when you have a preference: by default PR Steward selects an approach on its own and doesn't ask you which to take. If you care how something is done, say so at the scope that fits.

| You want to affect | Use |
| :- | :- |
| One pull request that you opened | A comment on it that starts with `@claude` |
| Every pull request that you open | Your settings on claude.ai |
| Everyone's pull requests in a repository | A file at `.claude/skills/steward/SKILL.md` in that repository |

**A need specific to one pull request** belongs in a comment:

```text
@claude only fix the lint failures. I'm still working on the tests.
```

**A personal preference** belongs in your claude.ai settings. There you can turn PR Steward off or limit it, choose what it works on, or enter instructions.

**A team convention** belongs in `.claude/skills/steward/SKILL.md`. Instructions saved there change most of the defaults, though not all, for everyone's pull requests in that repository.

**No help at all on one pull request** needs no settings change. Comment `@claude stop`, or take the `claude-pr-steward-watching` label off that pull request.